An administrator may see Claude for M365 send Sentry a session record early in startup, with the browser's user agent string and possibly the user's account ID. Such records count sessions and crashes, and they go out before the add-in loads organization settings. Other data keeps flowing afterwards: feature-flag requests, feature variants sent directly to Anthropic, identifiers on model requests, Anthropic-bound traces, logs, and metrics (crash log records excepted), and a few usage events without conversation content, file contents, or file names. For Claude account sign-ins, all of this lies outside the reach of the organization's setting that turns off third-party analytics.